A freelance photographer is looking at a row from her books that shows -250 and a date of October 31. She can't tell whether the money came in or went out, or whether the date is when she bought something or when it was posted.

The QuickBooks reference in the month-end-prep skill, part of Anthropic's small-business plugin, explains three fields of the transaction register, the month's line-by-line list. `TxnDate` is the transaction date, not the posting date. `TxnType` names the kind of transaction: Invoice, Payment, Expense, Deposit and so on. `Amount` is positive for income and negative for expense in most QuickBooks exports.

Read that way, her row is most likely a $250 expense transacted on October 31. The sign convention holds for most exports rather than all, and `TxnType` on the same row states the kind of transaction.